**Confirming which account a Confluence Cloud request runs as**

A quick sanity check when working with Confluence Cloud is to ask the API which user is authenticated. The newer v2 API, under `/api/v2/`, cannot answer this: Anthropic's confluence-api skill (part of the claude-tag-plugins repository) notes in its endpoint reference that "v2 has no user endpoints yet — use v1." Lookups of users and groups are therefore made with v1, and the call that returns the authenticated user is this one:

```
GET /rest/api/user/current
```